**I told Claude Sonnet 5.5 to "minimize tool calls" to keep things lean. Could that be why my research assistant describes rules from memory?**

It could be, and that instruction is the first thing to remove. On chat and knowledge-work tasks, Claude Sonnet 5.5 sometimes answers from its training knowledge when a web search would have caught details that have since changed, such as what is allowed, required, or charged.

Go through your prompt for language that discourages tool use and take it out. "Minimize tool calls" is one example, and "only use tools when strictly necessary" is another. Research and support products are where this matters most, because their answers depend on current details.